To protect the settings endpoint for a hotel group's front-desk computers, Hana put a username and password straight into its address. She would like a cleaner method that spares receptionists a separate login.

The endpoint is a bootstrap server, an HTTPS service that returns Claude Desktop configuration. The `bootstrapHeaders` key, an object of name → value pairs available since version 1.32885.1, sets HTTP headers sent on every bootstrap config fetch. It should be used instead of embedding `user:pass@` in the URL.

```json
{"bootstrapHeaders": {"Authorization": "Bearer YOUR_TOKEN"}}
```

Header values are masked in diagnostics and telemetry. If `bootstrapOidc` is unset, the app treats these headers as sufficient authentication and requires no per-user sign-in for the bootstrap fetch. Hana sets the key in an MDM profile or the local configuration file, since it is ignored in the server's response.